An architect's assistant tool compiles supplier options for a building project. Ten minutes into a long run, the user notices that it is researching timber cladding although the client has just switched to brick. In the developer's earlier home-made version, the only remedy was to wait for the finish and resubmit.

Claude Managed Agents (beta) allows course correction during a session, the running agent instance that performs the task. Two controls are available. The application can send additional user events, which are messages from the app to the agent, to guide it while it runs. It can also interrupt the agent to change direction.

The developer can expose both in the interface. A note such as "include suppliers within the region" goes out as another user event, while the switch from timber to brick is a case for an interrupt.